Amara leads support engineering for a machinery maker. Her team has many product manuals, some of them huge, and she needs to justify to her manager why the assistant should not just send whole manuals to Claude each time.

Retrieval Augmented Generation (RAG), which divides documents into chunks and puts only the relevant chunks into a prompt, gives her four arguments. Claude gets to focus on the most relevant content alone. The method scales up to very large documents. It handles multiple documents, which suits a shelf of manuals. Finally, the resulting Claude API prompts are smaller, so they cost less and run faster. She should also tell her manager the price of these gains: RAG takes more implementation work than placing everything in the prompt.